**`memories().list` in the Anthropic Rust SDK**

`client.beta().memory_stores().memories().list(MemoryListParams)` is the beta method in the Anthropic Rust SDK that lists the memories in a memory store. It calls `GET /v1/memory_stores/{memory_store_id}/memories`, and awaiting it returns `Page<BetaManagedAgentsMemoryListItem>`. The item type deserves attention: it is `BetaManagedAgentsMemoryListItem`, which differs from the `BetaManagedAgentsMemory` type returned by `create`, `retrieve` and `update` on the same client.

```rust
// params: MemoryListParams
client.beta().memory_stores().memories().list(params).await
// returns Page<BetaManagedAgentsMemoryListItem>
```